**Q: Our security team knows what to do if something goes wrong with our Red Team Access grant, but nothing is written down. Is that a problem?**

Yes. Red Team Access in Anthropic's Cyber Verification Program requires you to maintain a documented procedure for suspected compromise or misuse of the grant, and unwritten know-how is not a documented procedure. The document has to cover two things: credential revocation and seat suspension. It should address suspected cases of both compromise and misuse.

The Specialized Access version of this rule has a third item, notifying Anthropic. Anthropic may also request evidence of compliance at any access level.